Whether Google or Anthropic manages the Google Cloud offering makes no difference to how Claude Fable 5.2 is named. Claude Models on Google Cloud (Google managed) and Claude Models on Google Cloud (Anthropic managed) list one and the same model ID. A team that also calls the model through Microsoft Foundry or directly through the Claude API can keep a single value for all four: `claude-fable-5-2`.